**My Zoom immersive layout code uses fixed pixel positions. What should I change for Retina screens?**

Scale the coordinates by the display's pixel ratio. The immersive-mode example in the Zoom plugin (`partner-built/zoom-plugin` in anthropics/knowledge-work-plugins) says that for Retina/HiDPI displays you multiply coordinates by `window.devicePixelRatio`. Immersive mode is the Zoom Apps SDK Layers API view in which your app replaces the gallery view and places each participant's video itself. Read the ratio once, falling back to 1, and apply it to `x`, `y`, `width` and `height`. In the example, `zIndex`, which sets stacking order, is left unscaled:

```javascript
const dpr = window.devicePixelRatio || 1;

await zoomSdk.drawParticipant({
  participantUUID: uuid,
  x: 100 * dpr,
  y: 100 * dpr,
  width: 640 * dpr,
  height: 480 * dpr,
  zIndex: 1
});
```